**No citation, no fact**

Anything that cannot be tied to a citable origin is left out of a trial forecast. Acceptable citations are bracketed and inline, such as `[NCT01234567]` for a registry fact or `[URL sources/docs/<name>]` for an attached document lacking its own identifier, and a claim that has nothing to cite is omitted. This exclusion rule is written in clinical-trial-forecast/reference/sources.md, the reference that governs evidence for the Clinical Trial Forecast skill in Anthropic's anthropics/life-sciences repository.